**Q: I'm starting a new project on the Claude API. Should I just default to Claude Fable 5.2?**

For most workloads, no. Begin with the latest Claude Opus model and build evals for your task. If results fall short, raise the effort on that Opus model and run the evals again. Move to Claude Fable 5.2 when a Claude Opus model at higher effort still doesn't meet your requirements.

Claude Fable 5.2 is designed for demanding reasoning and for long-horizon agentic work, meaning agents that carry a task across many steps. When your evals show that you need it, its Claude API model ID is `claude-fable-5-2`.